Zero payouts from a connected payment processor is read as missing data, not as a month without settlements. Claude is instructed to tell the owner that nothing came back, record the gap in the report, and request a settlement CSV rather than reconcile against an empty set. That CSV, which is also the fallback when no processor is connected, has to show fees as well as gross amounts, because matching net to net is impossible without the fee column. The rule comes from month-end-prep, a skill in Anthropic's Small Business plugin.